The Cyber Verification Program (CVP), Anthropic's program for verified security professionals, offers all of its tiers on Amazon Bedrock: Defense Access, Red Team Access, and Specialized Access. Access through Bedrock carries a condition, however. An organization needs a data retention exemption, and that exemption has to cover the Cyber Verification Program.